**Schema-valid JSON from a Claude Code hook that exits 2**

Exit code 2 does not cause Claude Code to throw away valid JSON from a hook. If the hook's stdout passes schema validation, Claude Code still reads the JSON output fields. Those fields cannot reopen the action, however: a `permissionDecision` of `"allow"` leaves it blocked. JSON that sets `continue: false` is a separate case, since it takes precedence on events such as `Stop` and `SubagentStop`. On the `Elicitation` and `ElicitationResult` events, Claude Code ignores the `hookSpecificOutput` of a hook that exits 2.